**Our team calls Claude on Google Cloud, and honestly I keep mixing up the two offerings, the one Google runs and the one Anthropic runs. If I link our project to our Anthropic organization, which one do I get?**

Both are covered. Linking a Google Cloud project proves to Anthropic that you administer it, so that programs your organization is approved for can apply there. The link covers two platforms in that project:

* Claude Models on Google Cloud (Anthropic managed)
* Claude Models on Google Cloud (Google managed)

If you set up the Anthropic managed platform after linking, a refresh verifies the project again and links its new Claude Platform organization to yours. You can't undo that link yourself. Coverage also depends on the program, because a link can't make a program work on a platform that doesn't offer it.